A hobby gardener began what she thought would be a quick, disposable question to Claude, using the ghost icon. The conversation grew into a full planting calendar for the year, and now she is hunting for a button that would keep it with her other chats.

No such option exists. She is in an incognito chat, Claude's temporary conversation mode, and once an incognito chat has started it cannot be converted to a regular chat or saved to chat history.

She should copy the calendar into her own document before clicking the "x" in the upper right corner, because a closed incognito chat can't be reopened. To continue the planning in a conversation that is saved, she can start a regular chat and paste the calendar there.